Kofi, a playwright, sees two similarly named courses on Claude Academy and has studied neither. He is tempted to jump to the creative one and wonders whether he would be missing groundwork.

"AI Fluency for creative work" builds on the course "AI Fluency: Framework & Foundations" and adapts it to creative settings, where authorship, distinctiveness and the relationship with an audience raise considerations of their own. The creative course does touch on the foundational concepts, but only lightly. For a deeper understanding, participants should finish "AI Fluency: Framework & Foundations" before beginning the creative curriculum. Kofi's best order is therefore the foundations course first, followed by the creative course, where he can examine authorship and audience in relation to his plays.